**Q: Once the handbook-updates skill has reviewed my edit, what's still left for people to do? Does it sign off or tell employees?**

Neither. The `handbook-updates` skill in Anthropic's employment-legal plugin lists three things it does not do. It does not approve handbook changes, because HR or legal leadership does that. It does not communicate changes to employees. It also does not track acknowledgments, although its ready-to-publish checklist includes the acknowledgment process as an item if one is required. The skill's job is the analysis: diffing the proposed language against the current handbook, finding affected cross-references, assessing state supplements (state-specific additions to the handbook) and flagging any reduction in a promised benefit.